Access to tools is not always all a Claude skill contributes; some skills also carry specialized knowledge of a field. For those, Anthropic recommends building the domain expertise into the skill's logic, checking compliance before taking action, documenting comprehensively, and keeping governance clear. The fifth and last pattern in "The Complete Guide to Building Skills for Claude" covers this case under the name domain-specific intelligence.